`failed_check_accepted_risk` and `attested_accepted_risk` are the `status` values that mark an accepted risk in effect in Compliance API Security posture results, and such controls are rated `passed`. The acceptance depends on how the control's current value is worded. If Anthropic rewords that value, the accepted risk on it is not in effect. A later call to `GET /v1/compliance/organizations/{organization_id}/security_posture` can then return a different result for the control even though the organization changed no setting.